**Keeping the environment key away from sandbox pods**

In self-hosted sandboxes for Claude Managed Agents, the pod where a session runs is never given the environment key. What it receives, over TLS, is its work secret, which has a short-lived session token embedded in it. One other pod keeps the environment key, watches the environment's work queue by polling it, assigns a separate sandbox pod to every session and delivers the work secrets. That pod is `cma-dispatcher`, and a deployment runs just one.